`Channel instructions` are standing guidance for Claude Tag, Claude working in a team's Slack, entered on a channel's Configure page. Claude Tag reads them in every session in that channel, and they outrank channel memory, the notes Claude Tag records as it works. They cover tone, scope, what to route to a human, and what never to touch. A pilot channel might use this text:

```
Keep answers short and cite the dashboard you used. Only take on reporting questions for this team. Route anything about customer contracts to a human. Never touch production configs.
```